While hand-editing the config for her Claude Code plugin, a technical writer called Amara deleted one of the dashed lines near the top. The plugin's author wants the script to notice that kind of damage and refuse to continue.

Plugin settings files, named `.claude/plugin-name.local.md`, hold their fields in YAML frontmatter, which opens and closes with a line containing only `---`. The plugin-settings parsing guide in the plugin-dev toolkit (anthropics/claude-plugins-official) validates this structure by counting those marker lines with `grep -c`. A count below 2 means a marker is missing, so the script reports an invalid file on stderr and exits with status 1.

```bash
MARKER_COUNT=$(grep -c '^---$' "$FILE" 2>/dev/null || echo "0")

if [[ $MARKER_COUNT -lt 2 ]]; then
  echo "Invalid settings file: missing frontmatter markers" >&2
  exit 1
fi
```